An engineering manager half-remembers hearing, sometime in the spring, that Anthropic's coding tool had gained a way to take on very large jobs from start to finish. Before she mentions it in a planning meeting, she wants to know when it appeared and whether it has been generally released.

She is thinking of dynamic workflows in Claude Code. Anthropic introduced them on May 28, 2026, with the stated aim of helping Claude take on the most challenging tasks end-to-end. In a dynamic workflow, Claude writes orchestration scripts that run many subagents in parallel within a single session. An update added to that announcement reads: "Dynamic workflows are now generally available." So she can tell her team both the date of the introduction and that the feature has since reached general availability.